**Q: Our workspace lacks action logs, so the Common Room ROI skill can't see who's on a deal, right?**

It still can. Path B of the roi-attribution skill in the partner-built Common Room plugin, an outcome-first spot check for 10 or fewer named opportunities, finds an opportunity's contacts without action logs.

Claude queries Contact with `commonroom_list_objects`. The filter is a group with `target: "Object"` and the Opportunity Contact Role `cot_` id (the junction object). Inside it sits a group with `target: "Object"` and the Opportunity `cot_` id, which holds `stringFilter` `objectName` `eq <opp name>`.

The junction must be included explicitly, because skipping it returns nothing. Several opportunities require an `or` group of these filters, since `stringListFilter` on `objectName` errors.